**`api_key_scope_missing` (Claude Tag API error)**

`api_key_scope_missing` means that the API key lacks the scope that the request needs. In the Claude Tag API, which is in beta for organizations on a Claude Enterprise plan, `GET` requests need `read:claude_tag`, and `POST` and `DELETE` requests need `write:claude_tag`. The code appears in `error.details.error_code`. Limit who holds a key with `write:claude_tag`, because it can also change credentials and network access, and delete a channel's data.